Whichever predefined IAM role a caller has on Claude Models on Google Cloud (Anthropic managed), be it `roles/claude.viewer`, `roles/claude.user` or `roles/claude.admin`, the two Models routes are authorized for it. Fetching one model by ID with `GET /v1/models/{model_id}` is covered by `models.get`. Retrieving the list of models with `GET /v1/models` is covered by `models.list`.